To tell whether a Model Context Protocol (MCP) server was published to the MCP Registry (a preview service), read the JSON from a Registry API search and look for an entry whose `name` is the server's name. This request searches for a weather server:

```bash
curl "https://registry.modelcontextprotocol.io/v0.1/servers?search=io.github.my-username/weather"
```

A successfully published server's metadata appears in the response, inside the top-level array called `servers`. With the remaining fields shortened to dots, the result reads:

```text
{"servers":[{ ... "name":"io.github.my-username/weather" ... }]}
```